Ski resorts change by the hour. A guest-services agent needs the current state of about forty lifts and trails, and the developer holds each status as its own string. He wonders whether he must glue them into one block or send forty separate updates.

Neither is required. In Claude Managed Agents (beta), a `system.message` event adds system-level context to a session, and its `content` field accepts 1–1,000 text items. The field is spelled `Content` in C# and Go. Forty items fit in a single event, shown here in Python:

```python
client.beta.sessions.events.send(
    session.id,
    events=[
        {
            "type": "system.message",
            "content": [{"type": "text", "text": line} for line in lift_statuses],
        },
    ],
)
```

The minimum is one item, so skip the call when `lift_statuses` is empty. The agent's primary model must support mid-conversation system messages.